The amount of planning and design needed at the start differs between the two architectures for applications on the Claude API. With an agent, Claude receives basic tools and works out how to use them for the task. With the other approach, the developer defines the series of calls to Claude in advance, and more of the effort comes up front. The architecture carrying that heavier initial design cost is the workflow.